**Q: I assumed a Claude Code self-hosted runner I launch myself only ever runs my own sessions. A teammate says otherwise. Who's right?**

A: Your teammate, unless you passed `--lock-to-account`. A runner started with `claude self-hosted-runner` but without that flag can pick up sessions that other people start, and it runs them with your access to the machine.

To restrict the runner to your own sessions, add `--lock-to-account '<your-email>'` with the address you use at claude.ai. If you do want the runner to serve other people's sessions, harden the deployment first, before it takes any of their work. The runner belongs to Claude Code self-hosted environments, which run cloud sessions on your organization's infrastructure and are in public beta on Team and Enterprise plans.